`ANTHROPIC_AWS_WORKSPACE_ID` is the environment variable that `AwsBackend.fromEnv()` reads in the Anthropic Java SDK. For region and credentials, the method relies on the AWS default region/credential chain. `AwsBackend` is the backend for Claude Platform on AWS. It ships in `com.anthropic:anthropic-java-aws` and is available in beta.

```java
AnthropicClient client = AnthropicOkHttpClient.builder()
    .backend(AwsBackend.fromEnv())
    .build();
```